**Q: For Binder Gauntlet on Kubernetes, I take it Claude Code itself has to run on a GPU machine, like in the quickstart?**

It doesn't. The quickstart of Binder Gauntlet, Anthropic's plugin for de novo miniprotein binder design, asks for Claude Code on a machine with a GPU, but the cluster option, Route B, drops that requirement on Kubernetes. Claude Code can run on any machine that has `kubectl` and a kubeconfig context for the cluster, and that machine needs no GPU of its own. The GPU work happens in the cluster, where each GPU step runs as a batch job that the Claude Code session writes, submits, waits for and reads back.